The Tasks tab in Claude Duet, Anthropic's proactive agent for work, keeps all active, saved, and past tasks in one place. Tasks act as a shared to-do list between the user and Claude, where the user sees what is in progress and steers the work. They differ from channels, which are where the user talks about the work with Claude.